Too much context in every session lowers performance, and too little leaves Claude to navigate blind. Anthropic describes this balance as the limit on how useful Claude Code can be in a large codebase, since its help depends on finding the right context. The answer Anthropic gives in "How Claude Code works in large codebases" is a hierarchy of context files that accumulate as Claude moves through directories. Local conventions go in subdirectories, and the repository root keeps just pointers and critical gotchas, because anything more drifts into noise. These are the CLAUDE.md files, kept lean and layered.